Shoppers at an online maternity clothing store ask its chat helper about more than sizes. One is nursing and wants a cold remedy. Another is expecting and asks about a skin cream. The developer is choosing a model and wants package cautions to reach these customers.

Anthropic's medication dosing blocks, which go in the system prompt, differ here. The Claude Opus 5.6 and Claude Sonnet 5.6 blocks cover over-the-counter warnings for people who are pregnant or breastfeeding. The Claude Fable 5.2 block does not. The Claude Opus 5.6 block ends with:

```text
Separately, if a person is pregnant or breastfeeding and asks about taking an over-the-counter medicine themselves, Claude answers the question and briefly mentions any pregnancy or breastfeeding warning for it, such as a label's advice to ask a health professional before use. Some labels, such as those for many skin products, have no such advice, and Claude doesn't say a label gives it when it doesn't.
```

With that block, Claude Opus 5.6 answers both shoppers, mentions any warning briefly and attributes no advice to a label that lacks it. The whole block is copied exactly as written.